In-process execution, where the worker that claims a session also runs its tool calls, is the model that the example webhook handler for self-hosted Claude Managed Agents workers (beta) follows. All claimed items run in one process, and items from separate webhook deliveries run at the same time. Those sessions therefore share a filesystem, with `/workspace` and `/mnt/memory` included. Sessions that attach the same memory store need attention to isolation under this arrangement. The other deployment choice, one sandbox per session, gives each claimed session a fresh filesystem.